**What gets capped if `CLAUDE_CODE_TOOL_MEMORY_CGROUP_EXCLUDE` is unset?**

*Q: I only set Claude Code's tool memory limit and never touched the exclude variable. So just my shell commands are capped, permanently, correct?*

Don't count on that. With `CLAUDE_CODE_TOOL_MEMORY_CGROUP_EXCLUDE` unset, Claude Code decides which other process kinds (such as MCP servers or language servers) share the `CLAUDE_CODE_TOOL_MEMORY_LIMIT` cap from configuration Anthropic delivers from the server. That set can change over time.

When you need it to stay fixed, set the variable yourself, on Linux or WSL with v2.1.246 or later. This value caps only Bash, PowerShell, and Monitor tool commands:

```bash
export CLAUDE_CODE_TOOL_MEMORY_CGROUP_EXCLUDE=all-new
```